**Office hours for Claude Enterprise: how often, who runs them, and when do they matter most?**

Hold them weekly or biweekly. Office hours are drop-in sessions, part of the structured training for a Claude Enterprise deployment, where users show up with real work and get hands-on help.

The help comes from your champions, the enthusiastic early adopters chosen from each department or team to drive adoption. As for timing, office hours are especially valuable in the first 30–60 days, so have them scheduled and staffed by launch. They sit alongside the all-staff introductory workshops and department-level sessions as another way to move people into regular, productive use of Claude.